**Briefing for IT admins: Suspend session deletion in Claude Desktop is deprecated**

An entry in Anthropic's Claude changelog dated November 3, 2026, and labeled Deprecated, announced that Suspend session deletion stops working on December 17, 2026. The entry concerns Claude Desktop on third-party clouds and is filed for IT and admins. In configuration, the setting is named `sessionRetentionHold`, and organizations that use it have idle sessions that it kept from being deleted.

*Who is affected.* The notice applies to admins of Claude Desktop on a third-party cloud who use Suspend session deletion.

*The deadline.* Those admins need to act before 12 pm PT on December 17, 2026. If they do not, the idle sessions that the setting kept are deleted for good.

*What changes in the software.* From that moment, Claude Desktop version 4.16336.0 and later ignore `sessionRetentionHold`. The retention periods that the admin has configured apply instead.

*What users see.* Anthropic states that users see no warning in the app, so Claude Desktop itself does not tell them that their idle sessions are about to be removed.

*The remedy in brief.* According to the changelog, an admin who wants to keep the idle sessions sets all three retention periods to 3,650 days first, and removes `sessionRetentionHold` once devices have the new periods.